**Checks that keep getting forgotten**

Priya, a safety coordinator for a trucking company, means to review her drivers' record every Monday, but the week often starts with other fires. She also hears about some problems days after they happen.

Two features of the Samsara MCP plugin for Claude match these needs, according to its marketplace listing. The first is scheduling recurring work; the listing's examples are a Monday safety review and a pre-dispatch check. The second is setting up alerts for things a user needs to catch early, such as hours of service violations, safety events and vehicle faults.

With her Samsara account connected to Claude through the plugin, Priya could schedule the Monday safety review as recurring work and set alerts for hours of service violations and safety events. A colleague in dispatch could schedule the pre-dispatch check.